**When the clock, not a person, triggers the agent**

Think of a spreadsheet that a Claude Managed Agents agent should refresh at regular intervals. Creating a session by hand for each refresh and sending it a kickoff event is unnecessary. The platform can start those runs itself, producing a new session on each firing with nobody involved. To set this up, call `deployments.create()` and pass both `schedule` and `initial_events`. The resulting deployment replaces the individual kickoff step that unscheduled sessions go through.